Devon, an IT administrator at a publishing house, is building an inventory of the access sets that Claude uses in Slack. For each one he wants its name, its purpose and the time it last changed.

Each set is a Bundle, a named set of access for a Slack channel or workspace. Given a `bundle_id`, the `anthropic_beta_claude_tag_bundle` data source in the Anthropic Terraform provider exposes six read-only String attributes:

- `id`: the Bundle's identifier, starting with `capp_`.
- `display_name`: the Bundle's name, always set.
- `description`: what the Bundle is for, null when it has none.
- `instructions`: instructions for Claude, null when it has none.
- `created_at`: time the Bundle was created.
- `updated_at`: time of the last change to the Bundle.

Devon uses `display_name`, `description` and `updated_at`. His inventory has to allow for an empty purpose, since `description` can be null.